One exception exists across the retention and HIPAA rules for agents whose tools execute on your own hosts, and it concerns retention alone. With the beta self-hosted sandboxes of Claude Managed Agents, HIPAA eligibility is absent without qualification. Zero data retention (ZDR) eligibility is absent too, apart from a single case. That case is self-hosted Managed Agents under Legacy ZDR, and it changes nothing on the HIPAA side.